An exposed public endpoint on one side, and wasted calls or slow routing on the other: these are the downsides to weigh when connecting a Claude ticket router to a support ticket system. The endpoint requirement comes with receiving webhook events from the ticket system, known as the push-based approach. Wasted calls might result from fetching tickets too often, and slowness from fetching them too rarely. Those two risks come with scheduled fetching, known as the pull-based approach.